**Q: A colleague insists that every organization calling the Claude API has to create user profiles. We only have internal tools that our employees use. True?**

Your colleague is mistaken. If only your own company uses Claude, you don't need user profiles. Whether you need them depends on who the requests are for. The feature exists for end customers, meaning customers who use Claude through your product or platform, such as app users talking to your support chatbot or developers buying API access from you. A user profile lets Anthropic tell such a customer's traffic apart from yours. Revisit the question if your customers later start using Claude through something that you ship, because their requests would arrive under your organization too.